A tester points a Windows meeting bot at a different meeting several times a day. Each time, he leaves Visual Studio and digs through folders to find the file that holds the meeting number and passcode.

The zoom-meeting-sdk-windows skill, in the Zoom plugin of Anthropic's knowledge-work-plugins repository, has a rule against this for Zoom Meeting SDK for Windows projects. The `config.json` file, which contains `sdk_jwt`, `meeting_number` and `passcode`, must be visible in Solution Explorer, Visual Studio's project file panel, and easily editable from there. Developers should never have to hunt for it in File Explorer. The skill's sample file is:

```json
{
  "sdk_jwt": "YOUR_JWT_TOKEN",
  "meeting_number": "1234567890",
  "passcode": "password123",
  "zak": ""
}
```

To meet the rule, the skill requires including the file in the `.vcxproj` as a `<None>` item and placing it in a "Config" filter in `.vcxproj.filters`.